An office manager at an architecture firm has photographed the staff for the company's team page. The pictures are usable but look unfinished, and she wants them cleaned up before they go online.

Polished headshots are one of the uses named on the Claude marketplace listing for Adobe for Creativity, a plugin that brings together Adobe Creative Cloud tools for images, vectors, design, and video. The listing offers a specific request to try: "Use portrait refinement to edit these headshots."

That wording suits her case because it refers to several headshots, and the listing says that the plugin can edit multiple assets at once. It also names the kind of edit she is after, portrait refinement, in one plain sentence.